**I assumed every letter we receive gets logged as a tracked matter in the litigation-legal plugin. Is that how it works?**

No. In the litigation-legal plugin of Anthropic's anthropics/claude-for-legal repository, not everything that comes in becomes a tracked matter. Incoming correspondence goes to the `inbound/` folder, which is kept separate from `matters/` (the tracked portfolio) and from `demand-letters/` (outbound demands the company sends). The reason for the separation is that inbound items have their own workflow: read the item, triage it, decide what to do, and then either respond or escalate it to a matter. Escalation is one possible ending of that workflow, not the default for every item.